**Q: `anthropic.Transport` and `anthropic.ProxiesTypes` were in my type annotations for ages. After going to v1 of the Python SDK they're missing. Were they moved to a submodule?**

They weren't moved. Version 1 of the Anthropic Python SDK removed both top-level exports, which were unused aliases of `httpx` types. The SDK's HTTP layer is now `httpx2`, an API-compatible fork of `httpx`, so take the types from that package directly. For transports, use `httpx2.BaseTransport` or `httpx2.AsyncBaseTransport`. For proxies, use `httpx2.Proxy`, or simply a proxy URL string:

```python
from anthropic import Anthropic, DefaultHttpxClient

client = Anthropic(
    http_client=DefaultHttpxClient(proxy="http://my.proxy.example"),
)
```

Other re-exports survived the upgrade: `anthropic.Timeout` and `anthropic.DefaultHttpxClient`, for instance, already point at `httpx2` and keep working unchanged.